`GetMemoryStore` is the AWS IAM action (prefix `aws-external-anthropic`) on Claude Platform on AWS that authorizes reading a memory store's metadata, all of its memories, and its memory version history:

```text
GET /v1/memory_stores/{id}
GET /v1/memory_stores/{id}/memories
GET /v1/memory_stores/{id}/memories/{id}
GET /v1/memory_stores/{id}/memory_versions
GET /v1/memory_stores/{id}/memory_versions/{id}
```

Three managed policies include it by way of their `Get*` wildcards: `AnthropicReadOnlyAccess`, `AnthropicInferenceAccess`, and `AnthropicLimitedAccess`.